Customers of a travel-planning app built on the Claude API watch a bare spinner while the agent compares routes, and many refresh the page thinking it froze. Long planning sessions also stall now and then while the history gets summarized.

The designer and developer can make the wait feel shorter through user experience changes. Streaming replies puts text on screen as it is written. While the model works, the app can show a thinking summary, progress updates or the tool that is currently running, such as the flight search.

For the occasional stall, the lever is to compact in the background, so no turn of a long conversation waits on a summary. Streaming and loading states target perceived wait time, so they pair well with levers that cut actual time, like fewer round trips or shorter output.